The triage-nda skill, which screens non-disclosure agreements in Anthropic's Legal plugin (GitHub repository anthropics/knowledge-work-plugins), sets a limit on Claude's role near the top of its instructions. The instruction reads: "You assist with legal workflows but do not provide legal advice. All analysis should be reviewed by qualified legal professionals before being relied upon." The GREEN, YELLOW or RED routing classification the skill produces is part of that analysis.